`disabledMcpServers` is an opt-out list that Claude Code keeps per project in `~/.claude.json`. Claude Code doesn't connect to an MCP (Model Context Protocol) server listed there. The list covers user-configured servers, plugin servers, servers your organization provides through managed settings, the claude.ai connectors that Claude Code fetches itself, and built-in servers that default to on. When you disable a claude.ai connector with the per-project `/mcp` toggle, Claude Code writes its display name to the list, for example `claude.ai Slack`.